When naming a new entry for the GitHub repository anthropics/claude-code-playground, a contributor leaves trademarks out. Neither the entry's name nor its folder name may include an Anthropic trademark like "Claude", a third-party trademark, or a third-party product name. An entry may still sit under `claude-code/` or under the model folder within `launch-demos/`, since these fixed parent directories are not counted. The rule is an item in the pre-flight checklist, `_template/PREFLIGHT.md`, which is completed before a pull request.